`access_token` can refer to two different credentials in a Linked billing integration (beta, Claude Platform), so keep them apart. Your operator service account, the identity your back end sends requests as, has its own token. The `access_token` in the code exchange response is the customer's: its billing reach covers that one customer, and it works for up to 1 hour. Store it as a secret.